# Worked example: tuning what fails in two Claude Security workflows

A team runs both GitHub Actions workflows of the Claude Security plugin for Claude Code: one reviews pull requests, and one scans the whole repository on a schedule. The team uses a merge queue.

**The pull request threshold.** The `fail_on` input sets which findings fail the review job. The team weighs two values. With `medium`, more flaws are caught and more merges are blocked. With `confident-high`, fewer merges are blocked, but a real CRITICAL or HIGH finding passes if it has medium or low confidence. Since AI agents set severity and confidence, and both can change between runs, the team picks `fail_on: medium`.

**The scheduled steps.** The team keeps the sample's checkout step and `model: opus`, then turns on the three optional inputs that the sample shows:

```yaml
      - uses: actions/checkout@v5
        with:
          fetch-depth: 0
          persist-credentials: false

      - uses: anthropics/claude-plugins-official/plugins/claude-security
        with:
          anthropic_api_key: ${{ secrets.ANTHROPIC_API_KEY }}
          scan_effort: low
          model: opus
          scheduled_fail_on: never
          allowed_bots: github-merge-queue[bot]
```

The `scan_effort` input accepts `low`, `medium` (the default) or `high`. With `scheduled_fail_on: never`, findings do not fail the scheduled job. The `allowed_bots` line covers the merge queue: GitHub usually runs a schedule as the last account to change its `cron` line, and if that is an app which `allowed_bots` does not name, the job fails.

**Reading the result.** The team opens the job summary, where the report appears without suggested fixes. Its Coverage section names any folders set aside for having no product code, such as tests. Should a finding be a hard-coded credential, the summary would show only each finding's place, severity and CWE. To follow findings as alerts, the team adds code scanning.